When Claude in Chrome stops to ask about a connector tool although "Skip all approvals" is selected, the exception to Skip is at work. Claude is built to request permission every time it would use a connector tool that the user has marked "Always ask," and Skip mode does not remove that request. Anyone who schedules work should know that a scheduled task may reach its end without having used such a tool.